**Do artboard names matter in Claude Design? And where should I record why we picked tabs instead of a sidebar, so the reasoning survives the handoff?**

Names do matter when the prototype is going to be built in Claude Code, because Claude Code reads the names of artboards and components in the design. Give each artboard (one screen on the canvas) and each component a clear name before the build starts. A label like "Notifications – empty state" says far more than a vague one.

For the reasoning, add a note on the artboard itself, using the toolbar. Claude Code can read notes placed there. Record decisions at the moment you make them: if tabs won over a sidebar, write a sentence on that artboard explaining the reason.